**Q: Claude for Manufacturing: what do I say to get the RFQ intake skill going?**

Describe the job in ordinary words. The `customer-inquiry-intake` skill, which reads a customer's RFQ (request for quotation) into an intake form, is meant to be used when someone says things like:

- "an RFQ came in"
- "can we quote this"
- "should we bid this job"
- "read this inquiry"
- "what's missing from this RFQ?"

The Claude for Manufacturing README says that users do not need to memorize anything, and that describing the need is enough for the right skill to pick it up.